Two background jobs overlap in a birdwatching app: one checks spring sighting records, the other checks autumn ones. The developer has been guessing which worker belongs to which job from creation times, and the guesses go wrong whenever both jobs are busy.

Claude Managed Agents (beta) already labels them. Each job is a workflow run started through dynamic workflows, with an ID that begins with `wrun_`. Every thread the server creates for a run carries that ID in `workflow_run_id`, and so does the `session.thread_created` event that announces the thread. The app can therefore file a worker under its job the moment the announcement arrives, with no timing heuristics.

On any thread that doesn't belong to a run, and on the `session.thread_created` event for it, `workflow_run_id` is `null`. Those threads go in a separate group outside both jobs.